`database` is a check reported in the readiness answer of self-hosted Claude Managed Agents. In a `not_ready` answer, a `failed` state on this check has two possible meanings: the database rejected the server's login, as with a wrong password, or an open connection to the database broke. On the Docker Compose stack, the server log tells them apart:

```bash
docker compose logs -f cma-server
```

Should neither appear in the log, verify that the server can reach the database.